**Q: One rerun comment equals one billed run in Claude Approvals, right? I'm estimating costs for a monorepo.**

Not always. Every run that `@claude approvals rerun <classifier>` starts is billed, and a single comment can start more than one run.

The case to watch in a monorepo is a classifier that is defined in several places. If `.claude/classifiers/` folders in several subdirectories each define the classifier that you name, a comment such as `@claude approvals rerun repo/change_risk` can start several runs, and you pay for each one. For your estimate, count the runs that a comment can start rather than the number of comments posted on the pull request.